# Reference Card: Outbound and Inbound Session Events in Rust

One module, `anthropic::types::beta::sessions::events`, holds the types that a Rust SDK client needs to exchange events with a Claude Managed Agents session. The feature is in beta: its methods are under `client.beta()` and add the beta header themselves. Of the cloud platforms' clients, only `platforms::aws` and `platforms::google_cloud` have them.

**Outbound types**

- `BetaManagedAgentsEventParams` builds an event to send, such as a user turn with `user_message`.
- `EventSendParams` pairs a session ID with the events.
- `BetaManagedAgentsUserToolConfirmationResult` is your `Allow` or `Deny` for a paused tool call.

```rust
let events = client.beta().sessions().events();
let event = BetaManagedAgentsEventParams::user_message("Summarize the test output");
events
    .send(EventSendParams::builder().session_id(&session.id).events([event]).build())
    .await?;
```

Open the stream before this send, as it delivers only later events.

**Inbound types**

- `BetaManagedAgentsStreamSessionEvents` is the enum matched for each streamed event.
- `BetaManagedAgentsAgentMessageContentBlock` is one block of an agent message.
- `BetaManagedAgentsAgentEvaluatedPermission` is the permission on a tool call.

**Where to find the reply.** Match the `AgentMessage` variant, walk `message.content`, and take `text` from each `Text` block:

```rust
for block in message.content {
    if let BetaManagedAgentsAgentMessageContentBlock::Text(block) = block {
        println!("{}", block.text);
    }
}
```

**Where to find the reason for an early stop.** The `SessionStatusIdle` variant has `stop_details`, an `Option` that holds a value when the session stopped early. Calling `kind()` on it yields the cause, with a refusal as one example:

```rust
if let Some(details) = &idle.stop_details {
    eprintln!("Stopped early: {}", details.kind());
}
```

This field is separate from `idle.stop_reason`, whose `kind()` the loop checks on each idle event.